Before putting her building-energy assistant in front of clients, an engineer at an architecture firm wants a checklist of what her starter code doesn't cover. The assistant runs simulations that take minutes, using async tools on the Claude Messages API: the application answers a slow call with a `tool_result` whose `status` is `"running"` and sends the outcome later. Her code comes from the sample Python loop based on the docs tutorial "Build an async tool loop".

That sample omits five things to stay short:

1. Progress updates from running calls.
2. User messages after the first one.
3. Handling for failed requests beyond the SDK's retries.
4. The cases for server tools, the MCP connector and programmatic tool calling.
5. The `thinking` parameter and `fallbacks`.

She has to add each one that her product needs. The tutorial's own programs leave out the same things.